"Using LLMs to secure source code," Anthropic's May 27, 2026 guide, warns that a first vulnerability scan will surface more findings than expected. Most of them will require verification, which confirms that a finding is exploitable, and triage, which deduplicates findings and sets patching priority. Its budgeting advice follows from that: "Budget for the pipeline after the scan before you budget for more scanning."